**The top-level `id` of a `BetaWebhookEvent`**

In the Claude API beta webhooks, `BetaWebhookEvent` is the payload object, and its top-level `id` is a string that uniquely identifies the event. Its purpose is idempotency. A second field with the same name appears inside `data` and means something else: `data.id` is the ID of the resource named by the prefix of `data.type`, and it is deprecated.

```json
{
  "type": "event",
  "id": "<unique event identifier, for idempotency>",
  "created_at": "<RFC 3339 timestamp>",
  "data": {
    "type": "agent.archived",
    "agent_id": "<agent id>",
    "organization_id": "<organization id>",
    "workspace_id": "<workspace id>",
    "id": "<deprecated: the agent's id>"
  }
}
```